**Q: Our report generator ships incomplete summaries that look finished. I only test for `max_tokens`. Is that the sole way a Claude Messages API reply gets shortened, and what should readers see?**

Check `model_context_window_exceeded` too, which means the response filled the model's context window. Claude 4.5 and later models can return it, while earlier ones need the `model-context-window-exceeded-2025-08-26` beta header. For either `stop_reason`, append a notice marking the output as incomplete. In Python:

```python
notes = {
    "max_tokens": "[Response truncated due to max_tokens limit]",
    "model_context_window_exceeded": "[Response truncated due to context window limit]",
}
text = next((block.text for block in response.content if block.type == "text"), "")
if response.stop_reason in notes:
    text = f"{text}\n\n{notes[response.stop_reason]}"
```

Your other option is to continue generating from where the response left off. If the request enables Resumable Messages (beta), use that feature's steps for both values instead.